After revising the agent that answers questions for a travel company, Tomás wants to look only at the work done by version 2. His script pulls every session and throws away most of them. With Claude Managed Agents on Amazon Bedrock (beta), the List Sessions endpoint can do the narrowing for him. The `agent_id` query parameter keeps sessions created with one agent, and the integer `agent_version` parameter narrows those to a single version of it:

```
GET /anthropic/v1/sessions?agent_id=agent_011CZkYpogX7uDKUyvBTophP&agent_version=2
```

One condition matters here. The `agent_version` filter applies only when `agent_id` is also set, so a request carrying `agent_version=2` alone does not filter by version. If Tomás wants every version of the agent, he sends `agent_id` by itself.